Yuki, an engineering manager, is tempted to give Claude's Google Cloud identity a broad role. Her reasoning is that a built-in safeguard already stops Claude from creating keys or changing permissions when people ask in Slack.

The safeguard is **Block requests that mint new credentials**, on by default for Google Cloud identities in Claude Tag's federated agent access, and it is best effort. It may not catch some calls that create or read keys, passwords, or tokens, or that change who has access. For example, some Google APIs also serve a Model Context Protocol (MCP) endpoint, such as `https://bigquery.googleapis.com/mcp`. On services the block doesn't refuse entirely, it doesn't check tool calls to those endpoints, and such calls can do the same thing as a refused request.

The block doesn't replace least-privilege IAM, so Yuki grants a narrow role instead.